**`--json-schema` in Claude Code headless mode**

The `--json-schema` flag, paired with `--output-format json`, makes Claude constrain its output to the JSON schema you supply in Claude Code headless mode (the one-shot `-p` mode). The object matching the schema is placed in the `structured_output` field of the JSON response, where `jq` can extract it for a database or another script:

```bash
claude -p "Extract the exported function names from src/core/style.js" \
  --output-format json \
  --json-schema '{"type":"object","properties":{"functions":{"type":"array","items":{"type":"string"}}},"required":["functions"]}' \
 | jq '.structured_output.functions'
```

This command yields a clean array of function names.